**Panelist streams in Zoom webinar RTMS**

Panelist audio and video streams are the only webinar streams confirmed to be available via Zoom RTMS, according to the RTMS troubleshooting guide in the Zoom plugin of Anthropic's knowledge-work-plugins repository. Webinar attendees are view-only participants, and their streams may not be available individually. The guide therefore advises designing an application so that it works with panelist streams only.